A permission error on a first call to Claude Models on Google Cloud (Anthropic managed) has two things to rule out: a missing service and a missing IAM role, both on the project being called. Recent changes to either one may need a moment before they take effect. The service that has to be enabled is `claude.googleapis.com`, and the caller's role has to be `roles/claude.user` or `roles/claude.admin`.